**Q: Our team runs Claude Code through a cloud provider. Does `/insights` need a claude.ai subscription, and is it free to run?**

No particular subscription is needed. `/insights`, the Claude Code command that analyzes your recent sessions and writes a report on how you work, runs on any plan and with any provider.

It isn't free of usage, however. The analysis goes through the same provider and account as your regular sessions, and the tokens it consumes count against your plan or your API usage. For your team, that means the analysis runs through the cloud provider and account you already use for Claude Code.